**No schema file in this Go repo. Where does `input_schema` come from?**

*I grepped our project for `input_schema` and found nothing, yet it defines Claude tools through the SDK's tool runner. How does Claude know the parameters?*

The Go SDK produces the schema for you. Its beta tool runner reflects on the struct that your handler function accepts as input and reads the `jsonschema:` tags on its fields. Look for a struct like this one:

```go
type CalculateSumInput struct {
	A int `json:"a" jsonschema:"required,description=First number"`
	B int `json:"b" jsonschema:"required,description=Second number"`
}
```

The generated `input_schema` is an object with two `"integer"` properties, `a` and `b`, and both are listed as required:

```json
{
  "type": "object",
  "properties": {
    "a": { "type": "integer", "description": "First number" },
    "b": { "type": "integer", "description": "Second number" }
  },
  "required": ["a", "b"]
}
```